A decision made in a direct message or private thread is invisible to agents and remains lost to the organization, which is why public channels should be the default. Teams also repeat themselves less when they connect meetings, emails, calendars and document repositories, and an agent can be asked for the reasoning behind a decision and how circumstances have changed since, beyond the record itself. These three recommendations for using conversation history as a knowledge base come from Anthropic's article on how Slack builds human-agent teams.